Claude Enterprise is the enterprise AI platform that Quantium, a data analytics and AI consulting company, selected. Anthropic's case study on Quantium lists five things that made it stand out: exceptional performance on complex analytical problems, advanced reasoning for technical challenges, industry-leading data privacy protections, a strong commitment to responsible AI development, and versatility across business and technical work.